An id is what connects a user profile to a Claude API message request in Java. On the request side, `MessageCreateParams` takes it through one call:

```java
.userProfileId(id)
```

On the profile side, the id is returned by a dedicated service that can create a profile with `create(...)`, fetch one with `retrieve(id)` and enumerate them with `list()`. User profiles are non-beta in the Anthropic Java SDK, and the service is `client.userProfiles()`.